# Two edits, one outcome: how web tools get switched on

A self-hosted Claude Managed Agents server has more than one path to enabling `web_search` and `web_fetch`, the tools that search the web and read pages through the inference provider.

The explicit path is this block in the settings file, followed by applying the change:

```yaml
web_tools:
  enabled: true
```

The implicit path is easier to miss. Imagine an operator who plans to launch web access next month and decides to prepare by adding `web_tools.max_content_tokens`, which limits how many tokens of each fetched page the model reads. Once that change is applied, the limit holds for every agent and the tools are on. Adding `web_tools.allowed_domains` or `web_tools.blocked_domains` has the same side effect.

Both edits therefore carry the same consequences:

- **Session text can leave.** Search queries and fetched URLs can carry it to the provider's search service and to the sites that agents read.
- **Fetches are billed.** Each one adds a model request that the inference provider charges for. The token limit applies to the content of each page and doesn't remove that request.
- **A model gateway can break turns.** If a gateway in front of the provider rejects the two tool definitions, every turn fails for agents with the default toolset.

The operator in this example should hold the limit back until launch, and should first have the gateway's owner confirm that both definitions are forwarded unchanged to a provider that runs them.